Keyword matching keeps failing Dmitri, who sorts support mail for a small bike shop. A message saying "the frame arrived bent" contains none of his complaint words. He wants a judgment that his code can branch on, and a heads-up when something matches.

In the email-agent demo (anthropics/claude-agent-sdk-demos), a listener is a TypeScript script that responds to events like a new email. According to the demo's UI State and Components Specification, its `ListenerContext` already carries two methods for this job:

```typescript
callAgent: (options: AgentOptions) => Promise<StructuredOutput>;
notify: (message: string) => void;
```

`callAgent` calls an AI agent and resolves to structured output. The specification's example passes it a `prompt`, a `schema` and a `model`. Dmitri can define a schema with a boolean field for complaints, await the result and test that field. `notify` takes one message string and returns `void`, so it needs no `await`.